**Q: My understanding is that the work secret is purely a login token, so memory stores have nothing to do with it. Is that right?**

That's only half of its role. A self-hosted Claude Managed Agents (beta) worker authenticates with the work item's secret, the credential Anthropic issues for that session, and it also needs the secret to mount memory stores.

The `ant` CLI has two version thresholds as a result. From 1.32.0, the worker can run on the secret alone, with no environment key in the sandbox. Using memory stores that way takes 1.33.0 or later. If your per-session sandboxes mount memory, check the `ant` version in the image and confirm that `ANTHROPIC_WORK_SECRET` reaches the container.